**Q: Will my incognito conversations show up in Claude's monthly recap? And does the time I spend in them count anywhere?**

The monthly recap is designed to leave out incognito chats, which are the temporary Claude conversations that aren't saved to your chat history or to Claude's memory. Time is the exception. If you have the monthly recap, the time you have Claude open is still recorded, and that includes time spent in incognito chats. Suppose you spend an afternoon drafting a speech in an incognito chat: the recap is built to omit that chat, but the time Claude was open during the session is recorded.